**Step 3: Switch each environment**

Step 3 of the self-hosted Claude Managed Agents move to Agent Sandbox `v1beta1` on GKE deletes the warm pools, upgrades the sandbox chart, and restarts the dispatcher and any egress gateway:

```bash
kubectl -n cma delete sandboxwarmpools --all
helm upgrade cma kubernetes/chart --namespace cma -f cma-values.yaml --wait
kubectl -n cma rollout restart deployment
```

Run these from the top directory of the server's release archive. Substitute each environment's own namespace, Helm release, values files, and `--set` options.